**I ran /feedback on a cloud provider. Did Anthropic get it?**

*I've used the Claude Code CLI for a long time, and we just switched to a cloud provider. I hit a bug, ran `/feedback`, and figured the report was filed. Is that enough?*

It isn't filed yet. On a cloud provider, `/feedback` in the Claude Code CLI writes a local archive, and nothing leaves your computer until you send that file.

Running it was the right first step. For Claude Code CLI problems on a cloud provider, the order is to run `/feedback` and then contact your organization's Anthropic account team, sending the archive that the command wrote.